A site reliability engineer at a logistics firm already keeps her service's monitoring data in one platform and already uses Claude for much of her daily work. She wonders whether she can look into that monitoring data while talking with Claude.

If the platform is Coralogix, there is a plugin for this. Coralogix is listed in the Claude marketplace at claude.com/marketplace/plugins/coralogix, under the line "Explore and debug your Coralogix observability data." Observability data here means the logs, metrics and traces that a team collects about its running systems. The listing says the plugin brings Coralogix into an AI workflow, so that Claude can work with that data. To set it up, she opens the listing page and selects "Add to Claude," which opens in a new tab.